`.type` returns the Claude API's error type string for a failed request. Every subclass of `APIStatusError`, the SDK base class for non-2xx HTTP responses, exposes it. Typical values are `"invalid_request_error"`, `"authentication_error"`, `"rate_limit_error"` and `"overloaded_error"`. With this property, a handler can classify an error by its type name instead of by its HTTP status code. The spelling is `.type` in Python, TypeScript, Ruby and PHP, while Java calls `.errorType()` and Go calls `.Type()`.